**Retrying a flagged request instead of refusing it**

A flagged request in Claude Code gets a retry on another model, not a refusal, in the case where the configuration leaves only an older Opus model or no Opus model at all. This change came with version 2.1.314. It covers the situation where that limit is produced by `ANTHROPIC_DEFAULT_OPUS_MODEL`, by `availableModels` or by `deniedModels`.